A warehouse software engineer, Tomás, is writing a validator for the messages his client sends when it asks a server to run an inventory function. His first draft insists on an arguments object and ignores metadata, which gets the rules backwards.

Under Model Context Protocol (MCP) version 2026-07-28, the parameters of a `tools/call` request have the type `CallToolRequestParams`:

```ts
interface CallToolRequestParams {
  _meta: RequestMetaObject;
  inputResponses?: InputResponses;
  requestState?: string;
  name: string;
  arguments?: { [key: string]: unknown };
}
```

Two fields are mandatory: `_meta`, a `RequestMetaObject`, and `name`, a string holding the name of the tool. Three are optional: `arguments`, an object with string keys and values of any type that carries the tool's arguments; `inputResponses`, an `InputResponses` value; and `requestState`, a string. Tomás should reject parameters lacking `_meta` or `name` and accept parameters that have no `arguments`.